**Q: If I ask Claude by voice to write a document, the finished file ends up in the chat I'm already in, right?**

Yes. When you give Claude a task in voice mode, you open the finished work in the same chat where you asked for it. You also hear about the outcome as you talk, because Claude tells you about the results during the conversation. Suppose you ask Claude aloud to update a spreadsheet and then keep talking. Claude reports the results to you while the conversation is going, and you open the updated spreadsheet in that chat. Giving Claude tasks in voice mode was announced as a beta in Anthropic's Claude changelog on December 11, 2026.